`status: "input_required"` tells an MCP client that an asynchronous task is waiting on it. Under SEP-2663, the Tasks Extension proposal created 2026-04-27, the status can show up in a `tasks/get` response or in a `notifications/tasks` notification. The client SHOULD then fulfill the outstanding `inputRequests` by sending one or more `tasks/update` requests with corresponding `inputResponses`. Afterwards it SHOULD continue observing the task, by polling or by notifications, until a terminal state is reached. SEP-2663 is Final and historical, and the current Model Context Protocol specification is the authority.